# How to Get a Clickable Correlation Matrix from Claude and Reuse It

These steps use the Claude app at claude.ai, on web or desktop, to turn a data file into an interactive chart. The result is a correlation matrix, a grid showing the relationship between every pair of variables.

**1. Upload the CSV.** Nothing else is required as context, because the file itself gives Claude what it needs.

**2. Describe what you want to see.** A researcher preparing for a committee meeting could send this prompt:

```
Show me what this data is telling me. I'm looking for the strongest relationships in here. Can you give me a correlation matrix and let me click into any pair to see the scatter? Flag anything that surprises you. Don't hold back on making this readable; I'm presenting this to a committee.
```

Claude builds the grid inline and calls out the cells that stand out.

**3. Click a cell.** Whichever cell you pick, Claude opens the scatter plot for that pair of variables below the matrix. You do not lose the grid, since the detail unfolds beneath it.

**4. Check the flags.** A flagged cell might reflect a real relationship, a confound or a quirk of the sample, and the chart alone cannot tell you which. Ask follow-up questions before you rely on it.

**5. Take the visual with you.** Hover over the chart to see its options. Copying it as an image gives you a picture for slides. Save as Artifact is the option to pick when you want an interactive version to share with collaborators.